**Once the advisor tool is in my request, the model consults it on hard questions automatically. Correct?**

Don't count on that. An executor, the model answering the request, can have the advisor tool available and never call it. Anthropic saw this on GPQA Diamond, a 198-question graduate-level set, on October 7, 2026. Claude Haiku 5.5 and Claude Sonnet 5.5 each got a Claude Opus 5.5 advisor, with no prompt asking for consultations, at default effort, for two runs per configuration. Neither model called the advisor on any question.

The pairings did score slightly above the executor alone: 0.5 points for Claude Haiku 5.5 and 1.0 points for Claude Sonnet 5.5. Both differences were within run-to-run noise.